One tool call from Claude to a ski resort's lift-status server failed, and the on-call engineer wants to know which hops to check and in what order. The server is a private Model Context Protocol (MCP) server reached through an MCP tunnel on Claude Platform, a research preview on the Claude API.

A request leaves Anthropic and follows this path:

1. **cloudflared**, Cloudflare's open-source tunnel connector, carries the encrypted traffic from Anthropic to the proxy.
2. **The proxy**, Anthropic's routing component, terminates inner TLS and picks a destination from the request's hostname.
3. **The upstream MCP server**, here the lift-status server, receives the request.

The first two form the tunnel stack. Although one comes from Cloudflare and the other from Anthropic, both run inside the resort's own network, so the engineer can inspect them on the resort's infrastructure.